A developer building a tutoring app for high-school physics sends Claude's thinking blocks back on every turn, so the model can build on its earlier reasoning about a student's mistakes. Sessions run long, and she wants to shrink old history without losing the reasoning in the last few turns.

Compaction on the Claude API (beta, header `compact-2026-09-04`) fits, because the API itself writes the summary. Models with preserved thinking, such as claude-opus-5-6, run a prefix check: they compare each earlier thinking block with the conversation that produced it. A summary replaces part of that conversation, yet the check accepts the swap when the API is the author of the summary. She has the API compact the older turns and sends the compaction block followed by the recent turns. Their thinking can stay valid, provided the conditions on model, message order, `system` and `tools` are met.